**Q: I always treated the P labels as bug severities only. Someone put `P2` on a feature request in an MCP SDK repository. Was that a mistake?**

That labeling is allowed. In Model Context Protocol (MCP) SDK repositories, the priority label `P2` marks moderate issues and also valuable feature requests, so an actionable request for a worthwhile feature belongs there.

The neighbouring labels show where the boundaries fall. `P1` is defined as a significant bug affecting many users, and `P3` covers nice-to-haves and rare edge cases. Priority is its own category, separate from the type label. A feature request would have the type `enhancement`, or a GitHub native issue type in repositories that use those, with `P2` added only if the issue is actionable.